**Q: What comes with the Blockworks plugin for Claude?**

It includes four components:

- **Blockworks**, a connector that connects to `mcp.blockworks.com`.
- **crypto-research**, a skill that answers crypto questions with Blockworks data.
- **/research**, a command that researches a crypto asset, protocol or topic with Blockworks data and writes a cited brief.
- **crypto-analyst**, an agent that acts as a crypto research analyst and answers multi-part questions about assets, protocols and markets with Blockworks documents and datasets.

The plugin as a whole provides crypto research and market data from Blockworks and is listed in the Claude plugin marketplace.